**Q: I came across a plugin called regulatory-legal in Anthropic's claude-for-legal repo on GitHub. What does it actually do?**

It is the Regulatory Counsel Plugin, and it has three core jobs: watching regulatory feeds, diffing new regulations against your team's policy library, and surfacing the gaps that comparison turns up. It also learns your materiality threshold, meaning your own bar for what counts as important, so that it doesn't raise an alert every time a commissioner gives a speech. On the data side, the plugin is wired for the Federal Register API, direct feeds from regulators, and CourtListener.